**Q: Okay, so I've got a monitoring group created in Zoom Phone and I have its ID. How do I see who's in it, put people in it, or empty it out?**

A: Membership has its own path beneath the group: `/phone/monitoring_groups/{monitoringGroupId}/monitor_members`. The Zoom Phone API supports three methods on it. GET gets the members of the monitoring group, with the operation ID `listMembers`. POST adds members to the group, with the operation ID `addMembers`. DELETE removes all monitors or monitored members from the group, with the operation ID `removeMembers`. The path segment is `monitor_members`, not `members`. These operations appear under the Monitoring Groups tag in the Zoom Phone endpoint inventory of the Zoom plugin in Anthropic's knowledge-work-plugins repository.